The state strategy in the Contact Center web reference of the Zoom plugin, a partner-built Claude plugin, consists of three rules. All session data is keyed by `engagementId`. Event handlers are kept re-entrant and idempotent, meaning that they can safely be entered again and that repeating a call does not change the result. The `end` status is treated as the cleanup boundary.